Kenji, a release engineer, is reading two Claude Code plugins side by side and wonders when each one acts, what it changes in its settings file, and when that file disappears. The plugin-dev toolkit's plugin-settings reference answers all three questions for multi-agent-swarm and ralph-loop.

Each plugin attaches a Stop hook, but for different purposes. In multi-agent-swarm the Stop hook sends notifications; in ralph-loop it controls the loop.

Their updates differ as well. The multi-agent-swarm file, `.claude/multi-agent-swarm.local.md`, has its PR number and status updated over time, whereas `.claude/ralph-loop.local.md` has its iteration counter updated.

Deletion follows separate rules too. The multi-agent-swarm file is removed manually or on completion, and the ralph-loop file is removed when the loop exits.